A developer at a tutoring company runs lessons inside a Zoom Video SDK session and wants the tutor's app to tell the student's app to turn to the next exercise. She needs small messages of her own design to pass between people in the lesson.

The Zoom Video SDK command channel does this. The Linux example in the partner-built Zoom plugin, found in Anthropic's knowledge-work-plugins repository, describes it as a way to exchange custom data between participants within the same session. It lists four use cases: application-specific signaling, session transfer or waiting room coordination, real-time collaboration data, and custom control messages. Her "next exercise" signal is a custom control message. The example sends JSON strings such as this one through its `CommandHandler` wrapper class:

```cpp
m_cmdHandler->SendToAll("{\"type\":\"hello\"}");
```